**Up to 20 matches from a plain-language element search**

Twenty is the most matches that one element search returns in the Claude Messages API's browser toolset. The search starts from ordinary words describing the element or elements wanted; "add to cart button" and "search bar" are both valid descriptions. Matches arrive with element references, the identifiers used to point at a particular page element. The action that performs this lookup is named `find`.

```json
{ "query": "add to cart button" }
```